**My habit in PHP is to use enum cases instead of bare strings. Can I keep doing that for Managed Agents event types on Claude API version 2026-10-21?**

Not for required one-value types, because Anthropic's PHP SDK for that version removes their enums. Check an event against the string:

```php
// Before
$event->type === Type::AGENT_MESSAGE->value;

// After
$event->type === 'agent.message';
```

Setting a type works the same way. `withType()` on these classes accepts only the string now, and so does the `type` argument of the beta method `$client->beta->sessions->resources->add()`. In `add()`, that argument defaults to `'file'`, so you can skip it entirely.